**Q: Funny result: on a few items in our Claude API eval, a stripped-down prompt beats our carefully tuned one. Have we found cases where simpler is better?**

Perhaps, but suspect the eval first. An item where a clearly weaker variant outscores a clearly stronger one is called an inverted item, and it is far more often a bug in the case or the grader than a real inversion.

That makes such items a handy smoke test. List every item where the ranking flips and inspect each closely: read both outputs, check the expected answer, and see why the grader scored them as it did. Draw a conclusion about the prompts only for inversions that survive this inspection.